Is a cache miss a one-time charge or a recurring one? A developer of a ski resort concierge asks because the bot puts fresh lift status at the very start of its system prompt on each request.

With prompt caching on the Claude API, it depends on whether the change stays put. Anthropic's October 20, 2026 test used the Messages API and 5-minute cache on Claude Fable 5.1, Claude Opus 5.5, Claude Sonnet 5.5, and Claude Haiku 5.5. After a mid-conversation system message, a top-level effort change, or 25 tokens added to the system prompt's end, the following request read the new cached prefix, meaning the cached opening portion of the prompt. A new status line at the front wrote everything again.

The concierge should move lift status to the end of the newest user turn, where the test wrote only the new text.